**Why a chat approval alone changes nothing in the ACME Tickets portal**

Telling the merchant agent in chat to go ahead with a staged change leaves the change unapplied under the default setup of ACME Tickets, the entertainment demo in anthropics/commerce-agents. The merchant has to approve it on the preview card, whose button does the applying. To have the chat approval take effect directly, set `MERCHANT_REQUIRE_HOST_APPROVAL=0`.